The Claude desktop app lets a single task draw on local files, connectors, and the web together. Uploading and connectors, which link Claude to tools such as Gmail or Google Drive, already work everywhere Claude is used. On the desktop they combine with Claude's ability to view, edit, and save files directly on the computer. An example prompt is "Compare the invoices in my Vendors folder against the bills in Gmail, then check each vendor's website for current pricing."